Marcus wrote a nightly check that should report whether his organization's Compliance API is on. It always says "off", even on days when he knows better. His code compares the response's `state` directly with the string `"enabled"`.

The comparison fails because of the response shape. In the Claude API's Get Compliance Settings endpoint (`GET /v1/organizations/compliance_settings`), `state` is an object rather than a plain string. It takes one of two forms. `ComplianceSettingsStateEnabled` looks like this:

```json
{"type": "enabled"}
```

`ComplianceSettingsStateDisabled` looks like this:

```json
{"type": "disabled"}
```

Marcus needs to go one level deeper and read the `type` inside `state`, comparing that value with `"enabled"` or `"disabled"`. He should not confuse it with the top-level `type` of the response, which is `"compliance_settings"`.